A `Read` deny rule blocks specific paths from `@` inclusion in Claude Code: a file that matches the rule isn't included. The broader alternative is `CLAUDE_CODE_DISABLE_FILE_MENTIONS=1`, which stops `@` file and directory references in messages from including content, even for paths that hooks don't check. Matching `PreToolUse` hooks then run before Claude opens a referenced path with a tool such as `Read`. The variable needs Claude Code v2.1.299 or later and is ignored in project and local settings.